A progress widget in a property-management tool tracks a bulk job that rewrites maintenance notices. Its Java helper accepts the job object as an argument. The team has now moved the job onto a beta feature, and the developer must decide what type the helper's parameter should have.

The job is a Claude Message Batch, a group of Messages API requests processed asynchronously. On the ordinary path of the Claude Java SDK, `client.messages().batches()`, the batch object is a `MessageBatch`. On the beta path, `client.beta().messages().batches()`, which any batch needing a beta feature goes through, result classes gain a `Beta` prefix, so the object is a `BetaMessageBatch`:

```java
BetaMessageBatch batch = client.beta().messages().batches().create(params);
```

Here `params` is a `BatchCreateParams` from `com.anthropic.models.beta.messages.batches`; that class keeps its name. The helper's parameter, along with any field holding the batch, changes from `MessageBatch` to `BetaMessageBatch`.